**Q: I hit the left arrow on an empty prompt and my Claude Code conversation was replaced by a list of sessions. What happened, and can I disable that?**

You triggered the session-switching shortcut. Pressing `←` on an empty prompt, in a session you started in that terminal, moves the session to the background and opens agent view with its row already selected. Agent view is the screen for managing background sessions, so the shortcut lets you hop to another conversation without opening a new terminal.

Your conversation is still there as that row. If the shortcut keeps catching you out, open `/config` and turn it off with the `leftArrowOpensAgents` setting. Agent view is a research preview, and its shortcuts may change.